**Dreams API: research preview status**

The Dreams API, part of the Claude API, is in research preview. It runs dreams, asynchronous jobs that read a memory store and past sessions and write a reorganized version of that store, created with `POST /v1/dreams`. Research preview means that the request and response shapes are volatile. Stable endpoints get a deprecation period before they change, and the Dreams API's shapes may change without one.